**Our old programs are CICS and won't compile on my laptop. I assume that kills `modernize-transform` for us?**

It doesn't. The `modernize-transform` command in the Code Modernization plugin treats the legacy stack as advisory and never a blocker, unlike the target stack, whose toolchain is required. Claude is told to try a syntax-only compile of the module, and the command expects that this may fail. Legacy code often cannot build locally by its nature: CICS and IMS programs have no local translator, and their real runtime is a mainframe that you do not have on the machine. A failed compile changes how equivalence is proved, since the tests then rely on recorded traces and fixtures, but the transformation still goes ahead.